Students using a piano-practice coach each have an ongoing conversation kept in message threads. When a turn is refused, the backend posts a continue request to the same thread with the refusal's discount token and repeats it after any timeout. It never gets the discount.

Fallback credit, the Claude API beta that saves a retry on another model from caching costs paid twice, treats threads specially. A continue request can't redeem a token. The retry either creates a thread or uses no thread, and it carries the whole conversation along with the `system` and `tools` in effect. The token is also single-use, unlike tokens issued outside threads. A timeout or similar failure may use it up with no notice, and a single-use token that can't be used brings a 400 error or the reason `expired`, which can't be redeemed.